**Reading the reference resize function for Claude images, step by step (Python)**

Anthropic provides this implementation to compute the exact size to which Claude resizes an image:

```python
import math

def count_image_tokens(width: int, height: int) -> int:
    return math.ceil(width / 28) * math.ceil(height / 28)

def resized_size(width, height, max_edge=1568, max_tokens=1568):
    def fits(w, h):
        return (
            math.ceil(w / 28) * 28 <= max_edge
            and math.ceil(h / 28) * 28 <= max_edge
            and count_image_tokens(w, h) <= max_tokens
        )

    if fits(width, height):
        return (width, height)
    if height > width:
        resized_h, resized_w = resized_size(height, width, max_edge, max_tokens)
        return (resized_w, resized_h)

    aspect_ratio = width / height
    lo, hi = 1, width
    while lo + 1 < hi:
        mid = (lo + hi) // 2
        if fits(mid, max(round(mid / aspect_ratio), 1)):
            lo = mid
        else:
            hi = mid
    return (lo, max(round(lo / aspect_ratio), 1))
```

`count_image_tokens` gives the visual token cost: each dimension is divided by 28, rounded up, and the two results are multiplied. For 1075×1520 that is 39 × 55 = 2,145.

`fits` joins its tests with `and` because Claude requires the edge limit and the token limit to hold simultaneously. The defaults describe standard-tier models; high-resolution-tier models need `max_edge=2576` and `max_tokens=4784`.

The loop is a binary search along the long edge for the largest aspect-preserving size that passes.

Which test stops the search? For nearly all photos and screenshots, it is the token test. A 1920×1080 screenshot on the standard tier ends at 1456×819. The hand-scaled guess of 1568×882 meets the edge limit but costs 56 × 32 = 1,792 tokens, over the budget, and rescaling from that guess leaves every coordinate noticeably off target. The edge test decides only for elongated images such as panoramas or tall phone screenshots: a 4000×500 panorama stops at 1568×196, using just 392 tokens.